Getting faster output from a supported Claude model takes an explicit choice, because fast mode is opt-in. Someone building on Managed Agents makes that choice in the agent's model object, while someone calling the Messages API makes it on each request. In both products the field and value are identical: `speed: "fast"`. The exception is Microsoft Foundry, where the deployment determines the speed and the request omits that field.